**Q: My chats with Claude Sonnet 5.6 start simple and sometimes turn into a hard problem ten turns in. Is there a way to make it work harder from that point on?**

Yes. The feature for changing the effort level partway through a conversation is per-message effort. It is in beta, and only supported platforms offer it, so confirm that your platform is one of them before you design around it.

Effort is the level you set in the Messages API with `output_config.effort`. Claude Sonnet 5.6 has five levels and defaults to `medium`. With per-message effort, a conversation like yours could begin at `medium` and move to `high` when the difficult question arrives. Compare quality and cost on your own conversations to decide which levels are worth using.